Amara runs operations for a furniture company that uses Claude on a Team plan. Opening a new showroom involves several connected jobs, such as drafting a staffing plan, comparing suppliers, and writing launch announcements. She asks whether her company's plan offers a way for Claude to work on related jobs side by side instead of one after another.

The new Projects is the answer. The Claude changelog describes it as the place "where Claude runs related work as parallel threads," meaning that connected pieces of work proceed in separate threads alongside each other. The changelog says the new Projects is now in beta on Team and Enterprise plans.

Because Amara's company is on Team, its plan is one of the two named, and an organization on Enterprise is covered by the same announcement. On both plans the status is beta.